A merchant who accepts payments through Paytm and wants Claude to reach the account's payment operations can connect that Paytm merchant account through a listing on the Claude marketplace. Its tagline is "Make Claude your Paytm Payments assistant," and its address is claude.com/marketplace/plugins/paytm-for-business. The name of this listing is Paytm Payment Gateway.